**When deleting a skill fails with status 400**

A failed attempt to delete a skill with the Claude API may be one of the general HTTP errors that every method can produce, or it may carry an error code listed for this call. For the beta Delete Skill endpoint (`DELETE /v1/skills/{skill_id}`) there are two such listed codes, and they share HTTP status 400, so the status alone doesn't tell them apart. Their names are `organization_on_hold` and `claude_code_key_creator_not_member`.